`/goal`, `/loop` and Stop hooks in Claude Code share one limit: they keep the current session running between prompts. Work that should run independent of any open session belongs elsewhere. For jobs such as nightly tests or morning triage, Claude Code offers scheduling options in the form of cloud scheduled tasks and Desktop scheduled tasks.